The user-defined tool is the Claude API's route into application-specific logic. A developer writes its schema, runs its code and returns its results, and the operation behind it can be a database query, an HTTP call, a file write or whatever else the tool does. This category carries the vast majority of tool-use traffic. Claude's view of such a tool is limited to the schema it was given and the result that was returned; the implementation is never sent to it.